An open session is what links a local MCP server to the beta tool runner in Anthropic's Go SDK for the Claude API, and it has to outlast the run. Import `mcpsdk "github.com/modelcontextprotocol/go-sdk/mcp"`, identify the app by name and version in `mcpsdk.NewClient`, and obtain the session from `mcpClient.Connect`. Deferring the close keeps it available while the runner works:

```go
mcpClient := mcpsdk.NewClient(&mcpsdk.Implementation{Name: "my-app", Version: "1.0.0"}, nil)
session, err := mcpClient.Connect(ctx, &mcpsdk.CommandTransport{Command: exec.Command("mcp-server")}, nil)
if err != nil { log.Fatal(err) }
defer session.Close() // keep it open until the runner is done
```